Forced `tool_choice` and `thinking.type: "enabled"` are among the combinations that the Claude API rejects with `max_tokens: 0`. On Claude Fable 5.2, Claude Fable 5.1 and their Mythos counterparts, each of those settings already returns a 400 error. A prompt cache keep-alive, which re-sends the previous request with `max_tokens: 0`, therefore never meets these two conflicts on those models. The conflicts that can still occur are `stream: true`, structured outputs and Message Batches.